Forwarding to the next handler, written `call_next(request)` in the Anthropic Python SDK, splits a middleware function into an outbound half and an inbound half. Middleware is code that intercepts the SDK's requests and responses. Statements placed above the call run on the way out, where they can inspect or replace the request. Statements placed below it run on the way back, where they can inspect or replace the response.

```python
def two_halves(request, call_next):
    print("on the way out")
    response = call_next(request)
    print("on the way back")
    return response
```